**Q: When I initialize the Zoom Video SDK for Windows, one raw data memory mode setting applies to audio, video and share alike. Correct?**

Not quite: `ZoomVideoSDKInitParams`, the initialization structure, has three separate fields of type `ZoomVideoSDKRawDataMemoryMode`, one each for video, share and audio. The Windows API reference in the partner-built Zoom plugin, found in Anthropic's knowledge-work-plugins repository, also shows a boolean `enableIndirectRawdata` for indirect raw data access and an `extendParams` pointer to extended parameters. That pointer's type is `ZoomVideoSDKExtendParams`, a structure that includes `speakerTestFilePath`. The relevant members are:

```cpp
ZoomVideoSDKRawDataMemoryMode videoRawDataMemoryMode;
ZoomVideoSDKRawDataMemoryMode shareRawDataMemoryMode;
ZoomVideoSDKRawDataMemoryMode audioRawDataMemoryMode;
bool enableIndirectRawdata;          // Indirect raw data access
ZoomVideoSDKExtendParams* extendParams; // Extended parameters
```